The Zoom Canvas listing on the Claude marketplace, which describes connecting Zoom Canvas to Claude for work on documents, includes two tools whose names refer to blocks:

```
canvas_insert_block
canvas_delete_block
```

One name carries the verb insert and the other the verb delete. Both appear in the listing's tool list next to its file, data table, collaborator and general access tools.